**Adding a memory edit on Claude's legacy memory experience**

A memory edit is how specific information gets added to Claude's memory on the legacy memory experience, the older version of memory from chats. To add one, go to Settings > Your Claude and select "Open" or "Manage" next to Claude's memory. In the older Settings layout, the path is Settings > Capabilities, then "View and manage memory." From there, the user enters the information as an edit.